A contributor is building a feature for the Anthropic Python SDK that relies on a third-party package most users won't need. She has to decide where to declare it and what should happen for someone who hasn't installed it.

The anthropic-sdk-python CLAUDE.md separates two places. User-facing optional dependencies are extras, declared under `[project.optional-dependencies]`. The `[dependency-groups]` table is for development only. Since users of her feature will install the package themselves, it belongs in an extra.

For the missing case, code that needs an extra raises `MissingDependencyError`, and the error names the command that fixes the problem:

```sh
pip install anthropic[<extra>]
```

Here `<extra>` stands for the name of the extra her code requires. The document's rule is that missing extras raise a helpful error.